**Putting an engineer and a service account in the same workspace**

A new workspace may need a human developer and an automated identity. The first argument flips between the two Python calls, which is easy to miss. Adding the engineer begins with the workspace's ID, through `client.beta.organization.workspaces.members.add`. Adding the service account begins with that account's own ID, through `client.beta.organization.service_accounts.workspaces.add`, and this Claude Admin API call works only with an `org:admin` OAuth token.

```python
org = client.beta.organization
ws = org.workspaces.create(name="Production")
sa = org.service_accounts.create(name="inference-worker", organization_role="developer")

org.workspaces.members.add(ws.id, user_id="user_...", workspace_role="workspace_developer")
org.service_accounts.workspaces.add(sa.id, workspace_id=ws.id, workspace_role="workspace_developer")
```